Analysis of a business audience calls for definitions of that audience and rules for inclusion in each segment. Drafting both, while neither profiling individuals nor exposing personal information, is the purpose that the Claude marketplace listing for Business Context Skills - Automations.app assigns to the skill called business-context-audience-segments.